**Keep the prompts, recheck the tuning**

A developer upgrading from Claude Opus 4.8 can generally leave the existing prompts in place and expect good results. Adjustments fitted to an older model are a different matter. Prompt text added to compensate for image-handling problems may have become unnecessary and should be validated again. Inherited defaults for the amount of thinking, the effort setting, should be swept once more against the developer's own evals. Both checks belong in a move to Claude Opus 5.